"Bridge Callback Never Fires" is an entry on the Android troubleshooting page of the Zoom plugin's virtual-agent skill, in Anthropic's knowledge-work-plugins repository. It concerns the JavaScript (JS) bridge and gives two checks. The first is timing: JS bridge injection should run after page load and after the SDK is ready. The second is naming: the names used with `addJavascriptInterface` should match the names of the injected handlers.